**Q: Custom status line in Claude Code: easiest way to show how full the context window is?**

Read the percentage fields from the status line input, which is the data Claude Code supplies to your status line. Claude Code 2.1.6, released January 13, 2026, added two fields for easier context window display:

```
context_window.used_percentage
context_window.remaining_percentage
```

Use `context_window.used_percentage` to show how much of the context window has been used, and `context_window.remaining_percentage` to show how much is left. Pick whichever direction you prefer, or display both. Because the fields were added in 2.1.6, earlier versions did not include them in status line input, so confirm your release with `claude --version` if they are missing.